**Moderation rules written as a prompt**

A content moderation filter decides what happens to text that users submit, such as comments or post titles. The Claude Cookbook recipe "Building a moderation filter with Claude", written by Alex Albert and published on March 3, 2024, builds one for user-generated text with the Claude API. Its central idea is that the moderation rules and categories are defined directly in the prompt, which makes them easy to customize and to experiment with.

The method has three parts. The prompt first describes the categories to filter for, with "ALLOW" and "BLOCK" as the example pair, and gives detailed descriptions or examples of the content that falls into each. The text to be judged is then inserted into that same prompt. Last, Claude is asked to categorize the text according to the guidelines it has just read.

The recipe's example structure looks like this:

```
You are a content moderation expert tasked with categorizing user-generated text based on the following guidelines:
BLOCK CATEGORY:
- [Description or examples of content that should be blocked]
ALLOW CATEGORY:
- [Description or examples of content that is allowed]
Here is the user-generated text to categorize:
<user_text>{{USER_TEXT}}</user_text>
Based on the guidelines above, classify this text as either ALLOW or BLOCK. Return nothing else.
```

The opening sentence gives Claude the role of a content moderation expert. The two category lists carry the policy, and the `<user_text>` tags hold the submission. `{{USER_TEXT}}` is a placeholder that you replace with the actual text before sending the prompt through the Claude API. The closing line limits the reply, so the response should be one of two words, "ALLOW" or "BLOCK", and that word indicates how the text should be handled under your guidelines.